The `model` object in a Claude Managed Agents create-agent request holds the agent's model configuration. On July 22, 2026, it began accepting `effort`, which sets an effort level for that agent. Placement matters when writing the request: `effort` is passed inside `model` at the time the agent is created, as part of the model configuration.